Dana sells commercial roofing and spends much of her day inside Claude drafting follow-ups. After each client call she wants to text the customer, look back at what was said on the phone, and update the deal, and she would rather not leave Claude to do it.

Allo, a plugin on the Claude marketplace at claude.com/marketplace/plugins/allo, covers these tasks. According to its listing, Allo lets users send and receive SMS, pull call transcripts and recordings, and manage CRM (customer relationship management) contacts and deals, all directly from Claude. To get it, Dana opens the Allo page on the marketplace and uses the "Add to Claude" button. The listing's short summary reads "Send SMS, pull transcripts, and manage CRM contacts."